Agentic AI, as Anthropic's guide "Claude for the legal industry" describes it, means "systems that act on the work, not just answer questions about it." The guide says that across drafting, research, diligence and matter management, the legal industry has historically been fast to adopt any technology that drives productivity by accelerating repetitive workflows. In Anthropic's view, agentic AI is the technology that fills that role today.